**Q: My Slack bot from the claude-quickstarts Managed Agents bridge keeps answering with an old prompt, and I think an old model too. How can I tell which agent it's actually using?**

Read the `Using agent ... (from ...)` line that the bridge prints at startup. If it says `from CLAUDE_AGENT_ID`, there is no `claude-lock.json` entry and the bridge is using an ID from `.env` or `.env.local`. Bun loads both files, and an older setup of this bridge wrote IDs there.

There are two fixes: run `ant apply agents environments` in the bridge directory, which writes the agent and environment IDs to `claude-lock.json`, or delete the stale lines from those env files.